**Q: I have an agent and an environment created for Claude Managed Agents. What's the PHP call that starts an actual run, and where's its ID?**

A run happens in a session, which you create with `$client->beta->sessions->create()` in the SDK's beta namespace. Here `$agent` and `$environment` are the objects returned by your earlier create calls:

```php
$session = $client->beta->sessions->create(
    agent: ['type' => 'agent', 'id' => $agent->id, 'version' => $agent->version],
    environmentID: $environment->id,
    asyncTools: ['type' => 'enabled'],
    title: 'Quickstart session',
);
echo "Session ID: {$session->id}\n";
```

The `agent` array names the agent by ID and version. Watch the spelling of the named arguments: `environmentID` ends in capital `ID`, and `asyncTools` is camelCase. The session's ID is on `$session->id`, and you pass it to later calls such as `$client->beta->sessions->events->send()`.